After adding an upload setting inside the ticketing connector's entry, an IT administrator wonders whether he must repeat it for every other connector. In Claude Desktop on 3P (19.28495.1 or later), the setting doesn't go in an entry at all. `mcpFileUploadsEnabled` and `mcpFileDownloadsEnabled` belong in the managed configuration outside any server's entry, and each one applies to every `http` entry in `managedMcpServers`, the list of MCP servers deployed to users' devices:

```json
{
  "mcpFileUploadsEnabled": true,
  "mcpFileDownloadsEnabled": true,
  "managedMcpServers": [
    { "name": "internal-search", "transport": "http", "url": "https://mcp.example.corp", "oauth": true },
    { "name": "ticketing", "transport": "http", "url": "https://tickets.example.corp/mcp" }
  ]
}
```

Here both keys cover `internal-search` and `ticketing`, so Claude can send and save files with whichever of these servers supports file exchange. Both keys are off by default and don't work in a HIPAA-ready organization on the Enterprise Admin Console or in Code sessions on an SSH host.